Effort, the parameter that sets thinking depth on Claude Fable 5.2, is the control to change when easy turns run long or cost too much. Choose a lower level for those turns. Prompt wording doesn't replace it: in Anthropic's testing, a line asking for less thinking failed to stop Claude Fable 5.2 from thinking at `medium` effort and above. At `high`, which is the API default, and at higher levels, the model thinks ahead of almost every reply.